An application built on `AsyncAnthropic`, the asynchronous client in the Anthropic Python SDK, needs a desktop driver whose methods are `async def`. That covers each tool of the beta computer toolset (`computer_toolset_20260801`), such as `left_click`, `scroll` or `screenshot`, and it covers `close` too. Such a driver does not extend `BetaAbstractComputerToolset20260801`, the base class used with `Anthropic`. Its parent is the asynchronous counterpart, `BetaAsyncAbstractComputerToolset20260801`.